**Evidence for the next revision of a live Claude moderation setup**

Prompts, keywords and assessment criteria are meant to be refined step by step after a Claude moderation system reaches production, and performance data should guide those refinements. Regular measurement with metrics like precision and recall supplies that data. Separately, a record of which content types the system flags reveals trends and shows where improvement may be possible. Anthropic names these two production best practices "Continuously evaluate and improve" and "Analyze moderated content."